**Zoom recordings list fine, but transcript retrieval fails**

Searching or listing recordings through Zoom MCP can succeed while transcript-capable retrieval fails, and the tool `get_recording_resource` can fail with a scope error. In the Zoom plugin's MCP error reference, the likely explanation for both is a token that lacks content permission, for example one holding only list scope. The remedy it gives is adding the scope `cloud_recording:read:content` and minting a fresh token that carries it.